The sample spreadsheets for Noor's analytics plugin sit in `/data`, away from the workspace where the tests run. She listed `Read` in her test case and assumed Claude could then open any file on the computer.

In Claude Code's `claude plugin eval` (v2.1.269 or later), listing `Read`, `Glob`, or `Grep` by itself doesn't pre-approve every path on the machine. To pre-approve reads under a particular folder, she grants a `Read` rule whose path begins with `//`:

```bash
claude plugin eval . --allow-tools "Read(//data/**)"
```

Her colleague on native Windows keeps the same files in `C:\data`, and his rule is written `Read(//c/data/**)`. Since runs don't stop to ask permission, the rule has to be on the command line, and like any `--allow-tools` grant it applies to every case in the run.